**How to verify sign-up from your connector once it is live**

Sign-up from your connector is part of signing in with Claude, a beta service. It shows a dialog box in Claude with a **Continue with Claude** option to people who add your connector. After Anthropic turns the dialog box on for your listing, run the flow once the way a new customer would.

1. Pick a Claude account on a Free, Pro, Max, or Ultra plan. It must not have your connector yet, and it must have no account in your product.
2. Use a browser that isn't logged in to your product. The mobile apps won't do, because Claude for iOS and Claude for Android don't display the dialog box.
3. Add the connector from your listing. Avoid adding it through a plugin (a bundle of connectors and tools) that includes other connectors too. That route shows no dialog box when the plugin is added, although one can still appear later, during the plugin's setup.
4. Click **Continue with Claude** and complete the connection. Expect the same pages that you saw on your connector's test page on claude.ai.

If no dialog box appears, begin by confirming that Anthropic has turned it on. When that happened less than 2 hours ago, wait and try again.

A failed test calls for a request to Anthropic support to turn off the dialog box while you fix the cause. To run the test again as a new user, remove the connector from Claude, delete the test account in your product, and log out.